An engineer at a hiring startup faces a scaling problem. Every client wants a different simulated job, and if each new scenario means retraining a model on fresh examples, his small team cannot keep up.

Skillfully met the same choice when it picked a model for its job simulations. It evaluated several AI solutions and found that the others needed extensive fine-tuning, meaning additional model training, for each new simulation. According to Anthropic's case study, Claude delivered superior performance immediately, and this was one of Skillfully's two main reasons for selecting it. The practical outcome, as the case study reports it, is that Skillfully generates a large volume of AI-powered job simulations every week with Claude and does so without complex model fine-tuning.